An amateur observatory network processes overnight logs on an Azure virtual machine and has Claude turn them into morning recaps. The VM now has its own Azure identity, but the script's author doesn't know where to ask for proof of it.

For Workload Identity Federation with the Claude API, a VM or VM Scale Set with a managed identity attached gets its Microsoft Entra ID token from the Azure Instance Metadata Service (IMDS), the platform's local token endpoint:

```text
http://169.254.169.254/metadata/identity/oauth2/token
```

The call carries the header `Metadata: true` and uses `api-version=2018-02-01`. IMDS returns an Entra-issued JSON Web Token (JWT) for the identity, and the script exchanges it at Anthropic's `POST /v1/oauth/token` for an `sk-ant-oat01-...` access token.

These details apply to VMs and VM Scale Sets only. App Service, Functions and Container Apps cannot reach IMDS and use the URL in `IDENTITY_ENDPOINT`.